UI5 Modernization, a plugin in the claude.com marketplace for SAPUI5 and OpenUI5 applications, includes 19 specialized fix skills. These skills target specific UI5 linter rule categories, such as global namespace elimination, deprecated control replacement and module dependency resolution. According to the plugin's listing, each skill uses the UI5 linter for two jobs: detection and verification.